**Past workspaces count when you rewrite a key policy**

Every workspace an AWS KMS key is or was attached to needs its compartment ID listed when you swap out the policy on a customer-managed encryption key (CMEK) that already protects data. The IDs go in a `StringEquals` condition, inside a statement that preserves Anthropic's ability to decrypt that data. Its Sid is `AllowAnthropicCMEKDecryptExistingData`:

```json
{
  "Sid": "AllowAnthropicCMEKDecryptExistingData",
  "Effect": "Allow",
  "Principal": {
    "AWS": "arn:aws:iam::915198916910:role/anthropic-cmek-client-us"
  },
  "Action": "kms:Decrypt",
  "Resource": "*",
  "Condition": {
    "StringEquals": {
      "kms:EncryptionContext:anthropic:compartment_uuid": ["<COMPARTMENT_UUID>"]
    }
  }
}
```